An editor on a bank's research desk spends her afternoons deleting hedges and moving buried conclusions to the top of paragraphs. She wants to know what prose Claude is asked to produce when it assembles a stock report.

Task 5 (Report Assembly) of the initiating-coverage skill, in the equity-research plugin of Anthropic's anthropics/financial-services repository, sets seven professional writing standards:

1. **Front-load**: put the most important information first.
2. **Data-driven**: lead with numbers and metrics.
3. **Specific**: give concrete examples, not generic statements.
4. **Objective**: present facts and acknowledge risks.
5. **Confident**: state views clearly with supporting evidence.
6. **Active voice**: for example, "We estimate revenue will reach $500M".
7. **Precise**: avoid "might", "could" and "possibly".

The first and last standards cover her two recurring edits. Confidence is paired with supporting evidence, and risks still have to be acknowledged.